**Q: Half my team records voice clips in Slack rather than typing things out. Can Claude in Slack do anything with those?**

A: It can, provided Slack has transcribed the clip. The Claude Code 2.1.300 changelog, in its Claude Tag entries, added support for Slack voice clips in Claude in Slack. It works through text: Claude reads Slack's transcript of a clip when Slack has one. The transcript comes from Slack itself, so the support depends on Slack having a transcript for that particular clip.